`mem_...` is the ID form of a memory, a single text file that belongs to one Claude Managed Agents memory store (public beta). Its location in the store is given by `path`, and its size is capped at 100KB. Many small files are preferred over a few large ones. This Python call adds one memory to an existing `store`:

```python
client.beta.memory_stores.memories.create(
    store.id,
    path="/formatting_standards.md",
    content="All reports use GAAP formatting. Dates are ISO-8601...",
)
```